To read a session's PIN when it starts, learn an agent's name when one joins, or react when the session ends, a Zoom Cobrowse SDK developer registers callbacks with the `on` method of the `ZoomCobrowse` instance. In the Zoom plugin's features reference, the PIN arrives as `session.pin` in the `sessionStarted` callback and the name as `agent.name` in the `agentJoined` callback. The handler for `sessionEnded` is written with no parameter.

```javascript
cobrowse.on('sessionStarted', (session) => {
  console.log('Session started:', session.pin);
});
cobrowse.on('agentJoined', (agent) => {
  console.log('Agent joined:', agent.name);
});
cobrowse.on('sessionEnded', () => {
  console.log('Session ended');
});
```